An engineer at a customer survey company is writing a worker pool that sends open-ended answers to Claude for tagging. To size the pool, she has been raising the worker count a little at a time and watching for the point where the Claude API pushes back.

Guessing by experiment is unnecessary, because an organization's rate limits are displayed in the Claude Console. She can open this address:

```
https://platform.claude.com/spending/rate-limits
```

Rate limits are the maximum number of requests per minute (RPM) and tokens per minute (TPM) that the Claude API allows. They belong to the organization's usage tier, which is assigned automatically and can rise over time, so the page is worth revisiting when she resizes the pool. With the published values in hand, she can choose a worker count whose combined traffic fits within them.